**Worked example: reading a retention change and a members limit change**

An administrator is reading results from `GET /v1/compliance/activities`, the Compliance API endpoint that lists compliance activities. One result has the type `claude_organization_settings_updated`, meaning that organization settings were updated. The excerpt below shows part of it, with illustrative values:

```json
{
  "type": "claude_organization_settings_updated",
  "updates": [
    {
      "type": "data_retention_periods",
      "current_value": [
        { "data_type": "chat", "duration": 6, "timescale": "month" }
      ]
    },
    {
      "type": "members_limit",
      "current_value": 250,
      "previous_value": 200
    }
  ]
}
```

Start with the `updates` array. Every entry identifies its setting through `type` and normally gives the after and before values in `current_value` and `previous_value`, which are optional and nullable.

The first entry, `data_retention_periods`, records a change to the organization's data retention periods. Its values are arrays of objects (or null) rather than single values. Each object in `current_value` has three fields. The `data_type` field says which data the period covers, and it is one of `"all"`, `"artifact_private"`, `"artifact_shared"`, `"chat"` or `"project"`. The `duration` field is a number in the range -2147483648 to 2147483647. The `timescale` field is `"day"`, `"indefinite"` or `"month"`. Here the object pairs a duration of 6 with the month timescale for chat data. The `previous_value` array is omitted from this excerpt.

The second entry, `members_limit`, is simpler. It records a change to the organization's members limit as two numbers, either of which can be null. The setting was 200 immediately before the change and 250 immediately after it.